**Q: Which role do browser results go under, and how are they tied to Claude's calls?**

Use the `user` role. For Claude's browser use tool (`browser_toolset_20260801`), add one new `user` message holding a `tool_result` block for each call in the turn. Two fields make the link: `tool_use_id` copies the call's `id`, and `toolset_name` echoes the value from the call, which is `"browser"`.

```json
{
  "role": "user",
  "content": [
    {
      "type": "tool_result",
      "tool_use_id": "toolu_01D7FLrfh4GYq7yT1ULFeyMV",
      "toolset_name": "browser",
      "content": [
        { "type": "text", "text": "Clicked element ref_3." }
      ]
    }
  ]
}
```

Had the turn contained three calls, this same message would carry three result blocks, each with its own `tool_use_id`.